Collecting data, analyzing beats and misses against consensus, analyzing key metrics, generating charts and creating the report are the five stages of producing an earnings update. Claude is directed to carry them out using `skill: "earnings-analysis"`. That instruction appears in the third step, "Load Earnings Analysis Skill", of the earnings command in the equity-research vertical plugin of Anthropic's GitHub repository anthropics/financial-services.